A `browser_state` block (`BetaBrowserStateBlockParam`) in the Claude API's beta Messages endpoint describes the caller's browser after a call to a browser toolset member. It covers the full inventory of open tabs, which tab is active, and side effects of the call, namely tabs opened and download state changes. A `tool_result` may hold at most one, and only when it is a non-error result answering a browser toolset member `tool_use`. The server renders the text that the model sees from this block; the raw fields never reach the model.